Adaeze maintains the software of a print shop, where an agent can call her own function to start a print run. One call arrives with no sign of whether it was approved, and she is tempted to start the press anyway.

Her client reads the beta Stream Events endpoint for Managed Agents sessions in the Claude API, where custom tool calls appear as `BetaManagedAgentsAgentCustomToolUseEvent`. When the `evaluated_permission` field is absent from that event, no decision is shown, and the server may have refused the call.

She should hold the call and run the tool only once a `session.status_idle` event lists the call's id in `stop_reason.event_ids`. This holds even if the idle event takes a long time or never happens. If a result that she did not send appears for that id in the meantime, the server has closed the call, and the tool stays unstarted.